**Worked example: caching a tool-using agent on the Claude API**

An agent has a long static system prompt and a `messages` array that grows as it calls tools. The goal is to keep both parts readable from the prompt cache, which stores prompt prefixes up to positions called breakpoints.

*Step 1: confirm availability.* Automatic caching, the top-level `cache_control` field, does not exist on every model or platform. Where it is absent the field is rejected, and the agent must rely entirely on explicit block markers.

*Step 2: anchor the system prompt and automate the tail.* Where the feature is available, use both mechanisms:

```json
"cache_control": {"type": "ephemeral"},
"system": [
  {"type": "text", "text": "<agent instructions>", "cache_control": {"type": "ephemeral"}}
]
```

The marker on the last static system block secures a read point for the expensive shared text, and later activity in `messages` cannot remove it. The top-level field tracks the growing tail.

*Step 3: count positions per turn.* The cache's lookback window spans 20 blocks, and a turn that appends more than 20 positions can miss the previous entry. Suppose a turn adds 25 consecutive `tool_use` blocks followed by 25 consecutive `tool_result` blocks. Each run collapses to one position, so these 50 blocks count as two. A turn that really exceeds 20 positions calls for explicit breakpoints rather than automatic caching.

*Step 4: align lifetimes.* Both entries above default to a 5-minute TTL (time to live). To move the tail to an hour, add `ttl: "1h"` to the system marker as well as the top-level field, since a 1-hour entry cannot follow a 5-minute one. Extending only the system marker to an hour is permitted.

*Step 5: watch `usage`.* Constant `cache_creation_input_tokens` with `cache_read_input_tokens` short of the shared prefix is the signature of an automatic breakpoint landing after unique per-request content.